Running `/ide` in Claude Code from an external terminal installs the Claude Code IDE extension by default, in whichever of VS Code, Cursor, or Devin Desktop is running. To stop that install, edit the global config file `~/.claude.json` and add this:

```json
{
  "autoInstallIdeExtension": false
}
```

The Boolean behind the behavior is `autoInstallIdeExtension`, which is `true` unless you change it. Placing it in `settings.json` has no effect.